**Argo CD steps for changing a Claude Enterprise MCP tunnel**

Argo CD applies a change to a Claude Enterprise MCP tunnel in three steps: edit the values in the Application, start a manual sync, and watch the rollout. A new release adds a condition, which is that the chart is set only after the upgrade's checks pass. Argo CD 3.1 or later takes the chart's digest in `targetRevision`. Earlier versions need the verified chart copied to a registry that you control and that has immutable tags, with its exact version set.